**The `background-remover` component**

`background-remover` is a component of the Background Remover plugin in the Claude marketplace. Its description says to use it "whenever the person asks for the background of a photo or image to be removed, a cutout, or a transparent PNG of a subject." According to the same description, it delivers the result as a finished file with Background Remover by MegaScenes.